**`jwks` on a federation issuer**

The `jwks` field of a Claude API federation issuer (an OIDC identity provider trusted for workload identity federation) controls how the issuer's signing keys are obtained for signature verification. Its `type` selects one of three shapes: `discovery` resolves keys through OIDC discovery, `explicit_url` fetches them from a fixed JWKS URL, and `inline` provides a static key set. Omitting `jwks` from `POST /v1/organizations/federation_issuers` gives OIDC discovery, which can also be selected explicitly:

```json
"jwks": { "type": "discovery" }
```